**Everything I type in Claude Code returns "Claude ended this conversation." What can I still do?**

Claude ended your interactive session with the EndConversation tool, and the session is now locked. New prompts and most commands return this message:

```
Claude ended this conversation. Start a new session (or /clear) to continue.
```

Five commands still run in the locked session: `/clear`, `/resume`, `/help`, `/exit`, and `/feedback`. To keep working, do what the message says and either start a new Claude Code session or run `/clear`.